**No ready-made container to pull**

Operators deploying a Claude Code self-hosted environment, where cloud sessions execute on machines inside their network, will find no pre-built container from Anthropic. The tools that sessions need for your repositories, whether a compiler, a language runtime, a package manager or an MCP sidecar, are layered in by you on top of the `claude` binary. The result is your runner image, which you push to your registry and point your deployment at. Team and Enterprise plans have self-hosted environments in public beta.